**Why a more capable Claude model can cost less overall**

Fewer turns can outweigh a token rate. When an agent built on the Claude API finishes its work in a smaller number of turns, the end-to-end bill can drop, and a more capable or newer Claude model may get there sooner than the alternative. A model with a lower listed rate is thus not automatically the cheaper choice for a job. The figure that captures this is per-task cost, as distinct from per-token price.